While debugging a travel storefront built on anthropics/commerce-agents, a developer notices that the browser receives a card full of data, yet the tool result handed back to the model is much shorter. He wonders whether something is being lost.

Nothing is lost; the split is part of the presentation contract in the commerce-ui-tools skill. Presentation tools, the tools that put components on screen, all go through one runner: `run_presentation` in `commerce_common/presentation.py`. It takes a call the executor has already validated, enriches it with facts from the session, and emits the `ui` event. The enriched payload goes to the host only. What the model reads is the executor's `displayed_text` plus any notes from the enrich hook, the function that joins in those facts. To inspect the full card he looks at the `ui` event, not the model's tool result.